**Q: Hi! I've just taken over as admin for our Claude organization. Are Artifact types all-or-nothing, or can slides be handled differently from, say, dashboards?**

They are handled individually. Anthropic's built-in Artifact types include Slides, Design, Design systems, Claude Docs, Motion and Dashboards, and each of these six has its own organization setting that lets members create it. The Slides setting and the Dashboards setting are therefore two different settings.

You can see the split in the Claude Compliance API as well. When one of these settings changes, `GET /v1/compliance/activities` returns a `ClaudeOrganizationSettingsUpdated` activity whose `updates` array names the specific type, for example `artifact_type_slides_enabled` for Slides or `artifact_type_dashboards_enabled` for Dashboards. Note that the setting for the Design Artifact type is separate from the Claude Design setting.